**Q: I'm new to Anthropic's knowledge-work-plugins repo. If I use the data plugin for Databricks work, what SQL guidance does it actually include?**

The data plugin in Anthropic's knowledge-work-plugins GitHub repository contains a skill called `sql-queries`. One part of it is a reference for the Databricks SQL dialect, which covers date/time functions, Delta Lake features (time travel, table history and merge), and performance tips.

After the dialect references, the skill has a part titled "Common SQL Patterns." It gives worked examples of five things: window functions, CTEs (common table expressions, written with `WITH`) for readability, cohort retention, funnel analysis and deduplication. Databricks is one of several dialects in the skill, alongside PostgreSQL, Snowflake, BigQuery and Redshift.